**How many skills can an MCP server show, and how large can they be?**

Someone publishing skills from a Model Context Protocol (MCP) server for Claude Code has three numbers to plan around: 100, 16 MiB and 512. The first is the most skills that Claude Code shows for any one server. The other two are per-skill caps on total size and file count, and they hold for skills that Anthropic scans for security, which come from certain connectors. These ceilings are Claude Code's MCP skill limitations.